**Our admin revoked an agent's token at the authorization server, but the session is still calling tools. Why hasn't it noticed, and how long can this go on?**

Two behaviors of workload authorization grants (beta) in self-hosted Claude Managed Agents explain it. An access token that has been issued can keep working until it expires, even after revocation. Also, your servers reuse a session's token until it gets close to expiry, for an hour at most.

During that reuse window, the session can miss changes made at the authorization server. Revocation alone is therefore not an immediate cutoff. Removing the MCP server's entries and toolsets from the agent and its subagents is what makes new calls under the grant fail.